Marcus wrote a script that pulls his company's Claude organizations 50 at a time. It prints the first 50 and stops, and running it again prints the same 50. He knows that the parent organization has more.

The Compliance API's `GET /v1/compliance/organizations` endpoint paginates with two query parameters. `limit` caps the results per response, and `page` selects the next batch. Each response includes `has_more` and a `next_page` token, and Marcus has to pass that token as the `page` parameter of his next request:

```bash
curl "https://api.anthropic.com/v1/compliance/organizations?limit=50&page=$NEXT_PAGE" \
    -H 'anthropic-version: 2026-10-21' \
    -H "Authorization: Bearer $ANTHROPIC_COMPLIANCE_API_KEY"
```

Here `NEXT_PAGE` is a shell variable holding the `next_page` value from the previous response. His script should repeat the request with each new token for as long as `has_more` is true.